A travel itinerary app is pinned to an old Python SDK until next week's release, and a demo is tomorrow. Its agent saved day plans as text files, but the developer can't list files by session.

In Claude Managed Agents (beta), outputs are normally listed through the Files API's `scope_id` filter, which needs `anthropic` >= 0.92.0 in Python. When that filtering is unavailable, because of an older SDK or an endpoint error, a fallback exists. Send a follow-up `user.message` asking the agent to `read` each file under `/mnt/session/outputs/` and return the contents. The agent streams the file bodies back as `agent.message` text, which the app collects.

Two limits apply. The method works for text files only, so a map image can't come back this way, and it costs output tokens. It can unblock the demo, and `scope_id` listing should be the primary path after the upgrade.